To check a single key's settings, a Python script at a plant nursery chain downloads every key entry that Claude has for Slack and loops until the ID matches. The developer already knows the ID, so the loop is wasted work.

The Claude Tag API (beta, Claude Enterprise organizations only) reads one Claude Tag Bundle credential directly. In the Python SDK, pass the credential's `apc_` ID positionally and the Bundle's `capp_` ID as the `bundle_id` keyword:

```python
import anthropic

client = anthropic.Anthropic()

credential = client.beta.organization.claude_tag.bundles.credentials.retrieve(
    "apc_01SvpyRQK3nN6eH9uhRA7n1q",
    bundle_id="capp_011CZkZjLP1cWxj5EtMmdgbq",
)
print(credential.display_name)
```

Reading takes the `read:claude_tag` scope on the Enterprise Admin API key in `ANTHROPIC_API_KEY`. The result never holds the secret. This read is also the check to run before rotating a secret, since someone else might have changed the hosts or settings.